**Q: If my grace period is shorter than the drain wait on a Claude Code self-hosted runner, sessions just hop to another runner right away, don't they?**

They don't. When the stop timeout (the supervisor's wait between `SIGTERM` and the kill) runs out during the `--drain-wait-sec` wait, the host kills the runner with work still running. Its sessions get no `post-session` hook, so whatever that hook does is skipped. The runner also doesn't deregister, so the control plane can take a few minutes, and sometimes longer, to requeue those sessions.

To avoid this, set `terminationGracePeriodSeconds` on Kubernetes or `stop_grace_period` on Docker Compose to at least the number in the runner's `This runner needs up to` startup line. Self-hosted environments are in public beta on Team and Enterprise plans.